**As a Claude Console admin, I found a setting enabled that lets API keys perform sensitive actions. Nobody here turned it on. Should I worry?**

Anthropic most likely enabled it. On January 7, 2027, API keys lost the default ability to perform sensitive actions in a Claude Console organization, such as inviting members. The credential to use for those actions instead is an access token. So that existing scripts would keep working, Anthropic switched on the setting you found for most organizations whose keys had recently performed such actions.

It does deserve your review, because the setting also lets API keys manage admins. Find out which scripts depend on it, and move them to access tokens for sensitive actions such as invitations.